**I was told an MCP client must always call `tools/list` first, or it can't send parameter headers. True?**

Not under SEP-2243, the Final Model Context Protocol proposal on Streamable HTTP headers created 2026-02-04. A client needs the tool's `inputSchema` to know which parameters carry `x-mcp-header` and so become `Mcp-Param-*` headers, but `tools/list` is not the only way to get it. Clients MAY pre-load tool definitions by other means, for example from a previous session or from configuration, and emit the headers without calling `tools/list` beforehand.

The client still MUST use the most recently obtained schema. If the server rejects the request for missing or mismatched `Mcp-Param-*` headers, the client SHOULD call `tools/list` and retry. Authoritative requirements live in the current MCP specification.